Two clocks appear in a Claude Managed Agents webhook, and they answer different questions. One says when Anthropic made this particular attempt to deliver. It is renewed on each try, which keeps retries from failing the SDK's five-minute freshness check, and it travels in the `webhook-timestamp` header. The other says when the event happened, so it is the one to store as the event time. It is the `created_at` field of the payload:

```json
{"type": "event", "id": "whe_9d5c1f7e...", "created_at": "2026-03-18T14:05:22Z"}
```